**Test plan: edge cases for a client that follows Managed Agents workflow runs (beta)**

In Claude Managed Agents, an agent with dynamic workflows starts runs inside a session, and the client decides from events when the work is finished. Feed these recorded event sequences to the client and compare its behavior.

**Case 1: reconnect.** Drop the connection with two runs created and one ended.
*Expected:* the client rebuilds its state by listing session events with `types[]` set to `workflow_run.created` and `workflow_run.status_ended`, and finds one open run. It has no other route, because the API offers no endpoint that lists runs.

**Case 2: interrupt just after a run ends.** Deliver `workflow_run.status_ended`, send an interrupt, then deliver the resulting `session.status_idle`.
*Expected:* not done. The client's own request caused that idle, and a run has ended since the last idle that counted. The client accepts only an idle that comes after its next `user.message` or `user.define_outcome`.

**Case 3: interrupt with no recent run end.** Send an interrupt when no run has ended since the last idle that counted.
*Expected:* the resulting idle is handled like any other idle.

**Case 4: interrupt that pauses a run.**
*Expected:* not done, since the paused run is still open.

**Case 5: allowed custom tool.** Deliver `agent.custom_tool_use` with `evaluated_permission` set to `allow`.
*Expected:* the client runs the tool when the event arrives and sends `user.custom_tool_result` with the event's `id` as `custom_tool_use_id`.

**Case 6: refused answer.** Repeat case 5, but return a 400 for the answer, as the server can do after it has archived the calling thread. The Python SDK raises `anthropic.BadRequestError`.
*Expected:* the client logs the refusal and continues reading the stream.